How should a bicycle-repair chat app know that "my chain skips under load in two gears" deserves more work from the model than "what tire pressure do I need"? Its developer plans to raise effort, the Claude API setting for how many tokens the model spends, on hard turns only, using the per-message form that keeps the cached prefix.

That plan needs a decision-maker, and there are two options. Where the application already knows the task type, for example because the rider opened a "Diagnose a problem" screen, that knowledge can choose the level. Where riders only type free text, a classifier can label each turn as routine or hard. A classifier is not free: its own wait and its mistakes both count toward the result. The developer should therefore time and score the app on the eval with the classifier in place.